**No `:master` scope listed for Contact Center address books**

Someone searching the Zoom plugin's granular OAuth scopes reference for a `:master` version of an address book scope will not find one, because every address book entry there ends in `:admin`. That contrasts with the Conference Room Connector tables in the same file, where each endpoint carries an `:admin` and a `:master` scope. The address book scopes belong to Zoom Contact Center and begin with `contact_center`, as `contact_center:write:address_book:admin` does.